# Code review: a team runbook for resuming Claude Code in worktrees

The runbook under review covers a git worktree, a second checkout of the repository, that developers create themselves with `git worktree add` at `../hotfix`. Some of them work on Windows.

```bash
cd ../hotfix/src
claude --resume <session-id>
# no ID handy? from any directory:
claude --continue
# when finished, from the main checkout:
git worktree remove ../hotfix
```

**Lines 1 and 2: change the launch directory.** Claude Code re-enters a worktree from inside it when it created that worktree with git under `.claude/worktrees/`. From inside any other worktree, it re-enters only if it can vouch for it there. A subdirectory of a worktree made with `git worktree add` is one of the declined cases, along with a worktree that is its own repository and one without git metadata. `--resume` works in general from the main checkout or another directory of the repository, and for this worktree the runbook should say the main checkout.

**Lines 3 and 4: "any directory" is wrong.** `--continue` selects the most recent session recorded under the directory you start from, so the directory determines the session. On v2.1.359 or later, an interactive `--continue` can also select a more recent session that started in that directory and crashed in a worktree under `.claude/worktrees/`. Prefer `--resume` with an ID when one specific session is wanted.

**Line 6: add a Windows warning.** If the worktree contains an NTFS junction, a link to another folder, Git for Windows must be 2.54 or later before this command runs. Earlier versions can also delete the files in the junction's target folder.